A developer working through Anthropic's "Ship Your First Managed Agent" workshop wants to know which team owns each part of the pretend shop and which parts depend on the same storage. The answer is in `memory-seed/service-map.md`, inside the workshop's folder in the GitHub repository anthropics/cwc-workshops. The file holds sample data for the workshop's fictional e-commerce stack and opens with this table:

```
| Service | Team | Database | Other dependencies |
|---|---|---|---|
| checkout | payments | db-primary | stripe-api |
| cart | storefront | db-primary | none |
| inventory | supply | db-inventory | redis cache in front of SKU lookups |
| auth | identity | none | idp.internal |
```

Each row names a service, its owning team, its database and its other dependencies. Notes under the table spell out the sharing: checkout and cart both use db-primary, while inventory has its own database, db-inventory, which nothing else reads.